**A crossword helper that stalls every forty clues**

A crossword-construction app chats with setters for hours. Whenever the conversation gets long, it stops to write its own recap and the setter waits. The developer wants the recap produced off to the side.

Background compaction, also called async compaction, does this on the Messages API: a summary request runs while the conversation carries on with its full history, and the returned block later replaces the messages it covered. The feature is in beta on select models only, so requests must carry the `compact-2026-09-04` beta header. Beta headers give access to experimental features and new model capabilities before they become part of the standard API. In the Python SDK, the value goes in `betas`:

```python
pending = executor.submit(
    client.beta.messages.create,
    model="claude-opus-5-6",
    max_tokens=16000,
    system=SYSTEM,
    betas=["compact-2026-09-04"],
    messages=history.copy(),
    compaction={"type": "summarize"},
)
```

Here `executor` is a `ThreadPoolExecutor`, `SYSTEM` is the system prompt and `history` is the message list.